**Counting which model served each Fable 5 turn**

Logging the model named in the request gives incorrect numbers once fallback is active. Every Claude Fable 5 turn that a safety classifier blocks and Opus 4.8 then answers would be attributed to the wrong model. Accurate serving-model analytics need a check made turn by turn on the Claude API response. That check is `usage.iterations` in the final usage record.